A pet-boarding business sends owners a daily note about their animals, written with Claude by a scheduled worker. The worker must prove its identity to Okta first, and the developer has nowhere she trusts to keep a secret string that Okta also knows.

Workload Identity Federation with Okta supports a setup without a shared secret. In the Okta service app integration (type **API Services**), she selects **Public key / Private key** as the client authentication, the method called `private_key_jwt`, and registers the worker's public JWK with Okta. The worker then signs a client assertion with its private key when it requests a token. It exchanges the JWT that Okta returns with Anthropic for a short-lived access token to the Claude API.

A client secret remains an alternative, provided the environment can store one securely.